A data scientist at an agricultural company files a help desk ticket asking what Claude Code rules have been set for her team. The support technician who picks it up has the ID of her team's group and wants to see that one group's settings, without paging through everyone else's.

In the Claude API, the beta endpoint for this is Get RBAC Group Claude Code Managed Settings:

```
GET /v1/organizations/claude_code/managed_settings/rbac_groups/{rbac_group_id}
```

An RBAC Group is a group that an organization's members belong to. The technician replaces `{rbac_group_id}` with the ID of the data science group, and the call retrieves that RBAC Group's Claude Code managed settings. The HTTP method matters on this path: GET retrieves the settings, POST creates or replaces them, and DELETE deletes them. Since the ticket only asks what is in place, GET is the method to send.